A graduate student named Tomás asked Claude to draft a paragraph disclosing how AI had helped with his literature review. The draft read well, and he nearly pasted it in unread. One line claimed he had "verified all citations," yet he had checked only about half of them.

That paragraph is an AI diligence statement, which acknowledges what AI did and affirms responsibility for the output. When one is drafted with AI, the last step is to verify the statement itself, and it is an easy step to skip. The statement makes a claim about the author's process, so it has to be accurate. Tomás should read every sentence against what really happened. Phrases such as "verified all citations" or "cross-referenced with primary sources" can stay only if they are true. He can either check the remaining citations or reword the line.